**How do I cancel a goal in Claude Code once I've started it?**

Run `/goal clear`. A goal in Claude Code is a completion condition, set with `/goal`, that Claude keeps working toward turn after turn, and this command removes the active one before it resolves.

```text
/goal clear
```

Claude's reply tells you what happened. When a goal was running, Claude prints `Goal cleared:` followed by the condition, so you can see exactly what was dropped. When nothing was active, you get `No goal set` instead. A session holds only one goal at a time, so you never have to say which one to remove.